**Three choices to settle when starting on Claude Managed Agents: platform, model, sandbox**

**Which platform?** Managed Agents is in beta everywhere it is offered, under the beta header `managed-agents-2026-04-01`. The options are the Claude API, Claude Platform on AWS, and Claude Models on Google Cloud (Anthropic managed).

**Which model?** Pick an identifier from the supported set, and copy it exactly, since two entries carry a date suffix.

- Fable: `claude-fable-5-2`, `claude-fable-5-1`, `claude-fable-5`
- Mythos: `claude-mythos-5-2`, `claude-mythos-5-1`, `claude-mythos-5`, `claude-mythos-preview`
- Opus: `claude-opus-5-6`, `claude-opus-5-5`, `claude-opus-5`, `claude-opus-4-8`, `claude-opus-4-7`, `claude-opus-4-6`, `claude-opus-4-5-20251101`
- Sonnet: `claude-sonnet-5-6`, `claude-sonnet-5-5`, `claude-sonnet-5`, `claude-sonnet-4-6`
- Haiku: `claude-haiku-5-5`, `claude-haiku-4-5-20251001`

**Which kind of sandbox?** The sandbox is where the agent runs its commands, and there are two kinds.

| Question | `cloud` environment | Self-hosted sandbox |
| --- | --- | --- |
| Whose infrastructure? | Anthropic-managed | Yours |
| What is installed? | Languages, databases and utilities, usable immediately | Whatever your worker provides |
| Do the cloud specifications apply? | Yes | No |

Choose `cloud` when the agent should begin work in an isolated Linux container with no installation step. Choose self-hosted when the work has to happen on your own machines, and plan to supply the tooling yourself.

**What this means for stored data.** Sessions are stateful resources, and their transcripts persist until you delete them. Managed Agents is not eligible for zero data retention (ZDR), with one exception: self-hosted Managed Agents under Legacy ZDR.